**zoom-meeting-sdk-windows: the top debugging issue**

The zoom-meeting-sdk-windows skill, part of the partner-built Zoom plugin in anthropics/knowledge-work-plugins, ranks the most critical Zoom Windows Meeting SDK issues from real debugging. First on its list is callbacks not firing, which it attributes to a missing Windows message loop and puts at 99% of issues. The skill explains that the SDK dispatches callbacks through the Windows message pump, so without a loop calling `PeekMessage()` the messages are queued but never dispatched. Its guide on the problem is `troubleshooting/windows-message-loop.md`.